Deleting a repeated instruction from a Claude prompt can look harmless and obviously faster, but neither claim is established by looking. The edit might change the answers, and every workload differs in how its wait responds. Two pieces of evidence settle it: an eval result from the project showing that quality did not slip, and a timing on the same workload showing a shorter wait. Until then the trimmed prompt is only a proposal, which is the first ground rule of the `latency-optimize` subcommand in the `/claude-api` skill.